**Data freshness on Get Artifact Activity**

Get Artifact Activity (`GET /v1/organizations/analytics/artifacts` in the Claude API) typically makes a day's data available with a 1-day lag, although the exact lag varies by query. Figures for a day are not final when they first appear: they may be revised by a few percent over the following days. Requesting a `date` that is too recent produces an error, and that error names the latest day for which data is available.